Three classic Zoom OAuth scopes begin with `crc_account`, and all of them concern the Cisco/Polycom room account setting in Zoom's Conference Room Connector (CRC) group. `crc_account:read:admin` is associated with Get Cisco/Polycom Room Account Setting. `crc_account:write:admin` is associated with Update Cisco/Polycom Room Account Setting. `crc_account:master` is associated with both the Get and the Update API and applies to all sub accounts. The Zoom plugin's oauth skill in anthropics/knowledge-work-plugins lists all three.